Forty engineering teams at an appliance manufacturer register machine-to-machine apps on one Okta authorization server. The team behind a warranty-claim summarizer set up Claude API access that checks only where a token came from, assuming this limits entry to their own app.

It does not. Under Workload Identity Federation, a federation rule has a `match` block that decides which Okta tokens can be exchanged for an Anthropic access token. Every service app on the same Okta authorization server shares the same issuer. A rule that omits `subject_prefix` therefore matches all of them, and any team able to register a service app on that server could obtain a federated Anthropic token.

Okta puts the app's Client ID in the token's `sub` claim. Setting `subject_prefix` to the summarizer's full Client ID, with no trailing `*`, closes the gap.